Kwame, an IT administrator at a nonprofit, ran a script to list his organization's Claude Tag Bundles and got back a 403. The script printed the status and threw the rest of the response away, which left him guessing.

The detail he needed was in the discarded body. For List Bundles, the beta Claude API endpoint `GET /v1/organizations/claude_tag/bundles`, the method-specific error code is the value of `error.details.error_code`: the `error_code` field inside `details`, inside `error`. Values such as `api_key_scope_missing` or `organization_level_scoped_api_key_required` show up there.

Kwame changed the script to parse the body on failure and print that field next to the status. He did not assume every failure would be one of the endpoint's own codes. Any Claude API method, including this one, can also return the general HTTP errors, so the script prints the whole body for anything it does not recognize.